A museum educator preparing a slideshow on medieval bridges uses Claude through her institution's Enterprise plan, where an Owner has enabled image search results in Organization settings > Capabilities (they are off by default there). She finds a photograph she likes and is about to follow its link, but first asks a colleague whether clicking shares anything more.

It shares a little more. Claude's image results are powered by Bing Image Search, and if a user clicks a URL associated with an image, anonymized click data is sent to Bing. This comes in addition to the generic search request that Claude made from her query; her prompt itself isn't sent. The click data, like any data sent to Bing, is subject to Microsoft's privacy policy.